**I merged the session stream and a child's stream into one log, and a single delegated task shows up twice under opposite names. Which one is right?**

Both are right. In Claude Managed Agents multiagent sessions (beta), the direction of a cross-thread message event is relative to the thread whose stream carries it, not to the coordinator. One delegated task looks like this:

| Stream | Event |
|---|---|
| Primary (session-level) stream | `agent.thread_message_sent` |
| The child thread's own stream | `agent.thread_message_received` |

Record which stream each event came from when you merge them. A rule such as "`agent.thread_message_received` means a subagent finished" gives wrong answers on a child stream, where that event can be the task arriving at the subagent.